**AWS account links for Amazon Bedrock user profiles**

An AWS account link connects an account to the Anthropic organization that creates your user profiles, the records that attribute Claude requests to end customers. Each account that sends user profile IDs to Amazon Bedrock needs one first. For an account that should have Enterprise Frontier Safeguards or zero data retention (ZDR), always begin the link from AWS, and ask your Anthropic account team how. Link any other account from the Verification Portal, then report the linked accounts to your account team.